**The MCP 2026-07-28 Specification**

The Model Context Protocol (MCP) is an open standard for connecting AI agents to applications. On July 28, 2026, Anthropic announced that the protocol's fifth spec release, named MCP 2026-07-28, had gone live that day, with support being rolled out across Claude products. Anthropic called it one of the most significant spec releases to date and said companies across the ecosystem had been building on it alongside the MCP community since beta. The release made three main changes.

*Stateless core.* MCP had been a bidirectional stateful protocol. The 2026-07-28 release moves it to a request/response model, which means MCP servers can now be deployed on serverless and edge infrastructure. In Anthropic's account, this simplifies both building MCP servers for Claude and scaling their usage as adoption grows.

*Standardized extensions.* The release graduated official extensions. MCP Apps and Tasks now ship under a versioned extensions framework. That framework gives developers a formal path for adding capabilities such as interactive UIs and long-running work while leaving the core protocol unchanged.

*Auth hardening.* Authorization in MCP 2026-07-28 aligns with production OAuth 2.0 and OIDC deployments. As a result, MCP servers connect to enterprise identity systems like Entra or Okta without workarounds.

Each change addresses a different question: the stateless core affects where a server can run, the extensions framework affects how new capabilities are added, and the auth hardening affects how a server connects to an organization's identity system.